**Problem, exit-ticket and list keys in the `lesson.json` math mapping**

`shared.p1`..`pN` are the practice-problem keys in the math `lesson.json` mapping of Anthropic's `k12-lesson-plan-creation` skill, one per problem. Each has `{student: <prompt text>}` and optionally `{teacher: <what to watch for on this item>}` and `stimulus: [blocks]`. `shared.exit_ticket` must be a fresh item, never a duplicate of a practice problem. `shared.vocabulary`, `shared.misconceptions` and `shared.look_fors` are each registered as the block to be rendered, such as a `table` for misconceptions or a `list` for look-fors, since key names get no special-case rendering.